# Troubleshooting: after deploying managed settings for Claude Code's organization sign-in

These entries cover computers where an administrator deployed managed settings so that Claude Code follows the organization's Enterprise Admin Console.

**Claude Code starts for a developer who isn't signed in.** On a computer whose managed settings require the sign-in, a developer who never signed in, or who ran `claude auth logout`, should run `claude`, see `This computer's managed settings require a sign-in to Anthropic`, and watch Claude Code exit. If it starts, confirm two things: the version is 2.1.336 or later, and developers' accounts can read the file.

**Some developers can't start Claude Code at all.** Check their release channel. A key such as `"requiredMinimumVersion": "2.1.336"` blocks earlier versions, including those that ignore `enforceAnthropicSignIn`, the key that enforces the sign-in. Developers on `stable` stay blocked until that channel reaches the minimum. They belong on `latest` before the key is deployed.

**None of Claude Desktop's sessions start.** Look for `requiredMinimumVersion` on a computer that runs Claude Desktop on your provider. Claude Desktop uses a copy of Claude Code of its own that updates only when Claude Desktop does, and sessions fail while that copy is below the minimum. Neither that key nor `enforceAnthropicSignIn` should be set on such a computer. Use this instead, which refuses other organizations but doesn't require the sign-in:

```json
{
  "forceLoginOrgUUID": "xxxxxxxx-xxxx-xxxx-xxxx-xxxxxxxxxxxx",
  "parentSettingsBehavior": "merge"
}
```

**The sandbox for Claude Desktop's Code sessions isn't applied.** See whether `"parentSettingsBehavior": "merge"` sits next to `forceLoginOrgUUID`. When `parentSettingsBehavior` is absent, Claude Code disregards the settings that Claude Desktop passes to its sessions, the sandbox included.